**Does the Zoom plugin's REST API skill have triggers for error text, or only for API keywords?**

It has both kinds. The `triggers` list in the frontmatter of `build-zoom-rest-api-app`, the Zoom REST API skill in the Zoom plugin of Anthropic's knowledge-work-plugins repository, includes API terms such as "rest api", "zoom api", "api create meeting", "/v2/meetings", "recordings api", "server-to-server oauth", "account_credentials", "webhook verification", "crc" and "download_url". The same list also carries phrases taken from error messages, among them "invalid access token", "does not contain scopes" and "access token is expired".

```yaml
triggers:
  - "invalid access token"
  - "does not contain scopes"
  - "access token is expired"
```